A classifier that reads token probabilities, or a benchmark that pins a seed, loses that mechanism when its OpenAI client targets Claude. Anthropic's OpenAI SDK compatibility layer disregards `logprobs`, `top_logprobs` and `seed`, as well as `logit_bias`, `presence_penalty` and `frequency_penalty`. Other settings such code often carries are dropped too: `user`, `metadata`, `store`, `service_tier`, `prediction`, `modalities` and `audio` are all on the layer's ignored list.